Understanding that reaches past syntax to the architecture and implementation of code is what one CodeRabbit employee singled out about Claude. The model shows "an exceptional ability to grasp not just syntax, but underlying architectural patterns and implementation nuances," according to the quotation in Anthropic's CodeRabbit case study. That judgment belongs to Aravind Putrevu, who is identified there as the company's Developer Relations Lead.